**Agreeing with the browser about what the host is**

A URL check and the browser need to read an address alike, which a plain string split on the hostname won't guarantee. Backslashes are one case: browsers take `\` for `/` in web URLs. So the sample policy for the beta browser toolset in Anthropic's SDKs substitutes them before parsing. In TypeScript, where `withScheme` is the URL with a scheme ensured:

```typescript
const parsed = URL.parse(withScheme.replaceAll("\\", "/"));
```

Python's sample calls `urlsplit` and answers `False` if it raises `ValueError`. These samples aren't production grade; production code has to parse URLs the browser's way.